**Q: new to this. how do I reuse the same container between Claude API calls, and where do skills go?**

Both are handled by the optional `container` body parameter of the Claude Messages API (`POST /v1/messages`). Its purpose is to identify a container so that it can be reused across requests, and it takes one of two forms. The simple form is a plain string. The object form has two optional fields: `id`, which holds the container id, and `skills`, a list of skills to load into that container. The `skills` list accepts at most 20 entries.

```json
{
  "container": {
    "id": "YOUR_CONTAINER_ID",
    "skills": [{"type": "custom", "skill_id": "YOUR_SKILL_ID"}]
  }
}
```

Use the object form whenever you want skills loaded.